An IT administrator notices that the overnight job ran a second time for the same production day, and she worries that the production meeting will open two competing reports for Tuesday.

The `daily-production-report` skill in the Claude for Manufacturing plugin specifies that its run is idempotent, which here means that a re-run for the same production day rewrites that day's report and does not create a second one. A repeated run leaves one report for Tuesday.

The property matters because of when the report is made. Chain 3, the plugin's overnight batch, emits the report so that it exists before the morning meeting, and the run is built to be safe unattended. The trigger for that run belongs to the host rather than the plugin, and the skill tells Claude never to say the report has been scheduled.